Sofia, a data analyst on a Windows laptop, ran an installer for a Python project tool and immediately typed `uv` in the same window. The command was not recognized, and she assumed the install had failed.

The Python path of the Model Context Protocol (MCP) server tutorial uses `uv` to set up the project and environment, and the terminal has to be restarted after installing so that the `uv` command gets picked up. On Windows, the install command is:

```powershell
powershell -ExecutionPolicy ByPass -c "irm https://astral.sh/uv/install.ps1 | iex"
```

Her teammate on macOS, like anyone on Linux, uses this one:

```bash
curl -LsSf https://astral.sh/uv/install.sh | sh
```

Sofia closes her terminal, opens a new one, and continues building her Python MCP server with `uv` available.